The monitoring page for a real-estate listing generator counts how often a second model's planning help succeeds. It marks a success whenever a result block appears in the response, so it reports 100% even when consultations fail.

The generator uses the Claude API's advisor tool (beta `advisor-tool-2026-03-01`), where the request's model consults a stronger advisor model mid-generation. The response block type is always `advisor_tool_result`, so it reveals nothing about the outcome. The block's `content` is a discriminated union, an object whose type selects its fields: `advisor_result` for plaintext, `advisor_redacted_result` for encrypted output, or `advisor_tool_result_error` for failure. The advisor model determines which success shape arrives. Code should switch on the content type, as in this Python loop over a `client.beta.messages.create(...)` response:

```python
for block in response.content:
    if block.type == "advisor_tool_result":
        kind = block.content.type
        succeeded = kind in ("advisor_result", "advisor_redacted_result")
        print(kind, succeeded)
```